Within ten minutes, QA lead Fatima has a one-line question about the test setup, a follow-up to a login bug Claude is already fixing, and a list of three unrelated chores. She wonders whether she has to sort these into the right places herself.

She doesn't. In a Claude Code project, part of the Projects public beta on Pro, Max, Ultra, Team, and Enterprise plans, she sends everything to the project conversation and Claude decides where each message goes. Threads are the parallel sessions that do the work.

- A quick question usually gets its answer right in the conversation.
- New work goes to a new thread or to one already working in that area, and Claude tells her which.
- Several unrelated tasks in a single message become separate threads.

If a message lands somewhere she didn't intend, she can say so.